**Error: "Your organization restricts which accounts can be used from this network"**

The message **Your organization restricts which accounts can be used from this network. Contact your IT administrator.** is an in-product error in Claude for Government. It comes from a tenant restriction, in which the network's proxy sets an `Anthropic-Allowed-Tenant-Ids` header and the user's tenant is absent from its list. Two situations produce it: the user was already signed in when the restriction took effect, or the user's application made a request in the background.